An exported API key, auth token or base URL left over from another project can take precedence over the profile that a developer meant to use with the Anthropic CLI (`ant`). Naming the profile in `ANTHROPIC_PROFILE` does not fix it, since `ANTHROPIC_API_KEY`, `ANTHROPIC_AUTH_TOKEN` and `ANTHROPIC_BASE_URL` still win. What makes a request ignore them, from version 2.17.0 and for commands other than `ant beta:worker`, is the `--profile <name>` flag.